**I sent five user IDs to the effective spend limits endpoint and got four rows back with no error. Why? Also, what filters exist?**

A `user_ids[]` entry that isn't a current member is silently omitted from `data`, which explains the missing row. In the Claude Enterprise Admin API (public beta, Enterprise plans with usage credits enabled), `GET /v1/organizations/spend_limits/effective` takes three optional query parameters:

- `user_ids[]`: up to 100 `user_...` IDs, defaulting to all members
- `limit`: rows per page, from 1 to 1000, defaulting to 20
- `page`: the `next_page` cursor from a previous response

Repeat the bracketed name for each ID:

```
user_ids[]=user_01AbCdEfGh&user_ids[]=user_01JkLmNoPq
```

Don't change `user_ids[]` while reusing a cursor, because that returns a 400.